A Workload Identity Federation profile can manage organization resources through the Anthropic Terraform provider on the Claude API, provided its federation rule meets two requirements at once. The rule grants the `org:admin` scope, and you create such a rule in the Claude Console. The rule also targets a service account with `organization_role` equal to `admin`; the default, `developer`, falls short. Even then, federation's permissions and constraints limit what the profile can do.